The Claude SDKs locate the access token from an `ant` CLI sign-in by themselves, but with cURL you supply it on every Claude API request. Do that with the header option below:

```bash
-H "Authorization: Bearer $(ant auth print-credentials --access-token)"
```

The shell runs `ant auth print-credentials` with the `--access-token` flag and places the token after `Bearer`.